A vendor manager has a well-worn review form for online software subscriptions and wonders whether an AI coding tool needs an entirely new one. Anthropic's "The enterprise guide to securing coding agents," dated November 23, 2026, advises holding AI providers to a checklist similar to the existing SaaS (software as a service) one, with controls such as single sign-on, role-based access, data handling terms, and audit logs. For Claude Code, the guide lists single sign-on and role-based access control (Enterprise), managed like other enterprise tools. It points to a SOC 2 Type 2 report and an ISO 27001 certificate in the Anthropic Trust Center. On data handling, Anthropic says it doesn't train generative models on code or prompts under its commercial terms, unless the organization has chosen to share that data.